**Assumptions to keep and to drop when reading a Managed Agents stream**

Code that consumes Claude Managed Agents (beta) events carries assumptions about order and delivery. The workflow rows below apply to sessions whose agent has dynamic workflows turned on, since that is when `workflow_run.*` events arrive on the session's stream.

| Assumption | Verdict |
| --- | --- |
| A run is executing as soon as `workflow_run.created` arrives | Drop it. `workflow_run.status_running` marks the start and can come a while later. |
| The first status of a run is always "running" | Drop it. A run that is idle from the start might get `workflow_run.status_idle` first. |
| Some status event follows creation | Keep it, except after an interrupt, when none might arrive. |
| A pause at the session's budget is reported | Keep it. `workflow_run.status_idle` signals the pause, and `workflow_run.status_running` is sent again on resume. |
| A pause or resume after an interrupt is reported | Drop it. The idle event and the running event might each be absent. |
| A failing run announces its error before it ends | Keep it. `workflow_run.error` precedes `workflow_run.status_ended` with the same error, and the `type` of `result` on the ended event says how the run finished. |
| Every event type contains a dot | Drop it for streams that opted in to previews. |

The last row concerns event deltas, the stream-only previews of events still being generated. Persisted types follow `{domain}.{action}`, but `event_start` and `event_delta` do not, so a parser that splits on the dot needs a separate branch. `event_start` gives the upcoming event's `type` and `id`; each `event_delta` brings incremental content and points to that event with `event_id`. Neither is persisted.